**We have 90 approved sites, some scoped to a folder. Will that fit in a Managed Agents web fetch allowlist?**

Not as written. Claude Managed Agents (beta) uses the same `allowed_domains` and `blocked_domains` fields as domain filtering on the Messages API server tools, but it adds limits. Each list is capped at 64 domains, and a domain listed for `web_fetch` cannot include a path, so `example.com/*` has to become `example.com`. Violations get a 400 `invalid_request_error`.

To shorten the list, remember that a domain matches its subdomains: `example.com` can replace both `docs.example.com` and `api.example.com`, though it opens the other subdomains too. A `web_search` domain may carry a path suffix such as `example.com/blog`, but plain hostnames are preferred there as well.